**`endpoint_url` and `traces.endpoint_url`**

`endpoint_url` on a Claude API telemetry destination (an OpenTelemetry endpoint registered for an organization) is the base URL of its OTLP/HTTP endpoint, returned exactly as registered. Where traces go depends on a second field, `traces.endpoint_url`. If it is `null`, the API appends `/v1/traces` to `endpoint_url` and posts there. If it holds a full URL, the API posts traces to that URL. For the values below, traces go to `https://gateway.example.com/v1/traces`.

```json
{
  "endpoint_url": "https://gateway.example.com",
  "traces": {
    "endpoint_url": null
  }
}
```